An engineering manager at a logistics company has grouped access to the shipment-tracking API and a few allowed domains for her team. Some Claude Code sessions can call the API and others can't, and she wants to decide which ones get access.

That group of access is a Claude Tag bundle, a named set of access such as connectors and allowed domains. A session can use a bundle only in the places where the bundle applies. To set those places, she opens **Organization settings > Claude Tag** on claude.ai, goes to the **Bundles** tab under **Claude's access**, opens the bundle, and uses the switches under **Where it applies**. The choices cover Slack, a workspace, or a channel; **Everywhere**; and PR Steward. The same rule governs sessions on self-hosted runners that use bundles through the self-hosted Agent Proxy, which is in public beta.